**Q: When AI work on my project goes wrong, I tend to figure the AI simply messed up at the last step. Does the "AI Fluency for builders" course see it that way?**

It points further back. According to Claude Academy's "AI Fluency for builders" course, most AI failures trace to failures of description, discernment or diligence that were made earlier. So when a result is bad, the course's view suggests looking at what happened in those three areas before the failure became visible.

Description, Discernment and Diligence are three of the four competencies in the course's 4D Framework, and the fourth is Delegation. The claim covers most AI failures, not all of them.